# Security Review: An MCP Client That Trusts Its Server Too Much

These review notes measure a Model Context Protocol (MCP) client against specification revision 2026-07-28. The client received this schema from a server:

```json
{
  "$id": "https://example.com/schemas/person.json",
  "type": "object",
  "properties": { "home": { "$ref": "address.json" } }
}
```

**Finding 1: the validator fetched `address.json`.** The value looks local, but under an `https:` `$id` it resolves to a network URI. JSON Schema 2020-12 permits absolute URIs in `$ref`, yet MCP implementations MUST NOT dereference network URIs automatically. Once fetching is removed, a schema that fails to validate because of the unresolved reference SHOULD be rejected, not accepted as though it allowed everything.

**Finding 2: remote fetching ships enabled.** Keeping the feature is allowed as an opt-in mode, which MUST be disabled by default. When switched on, it SHOULD restrict hosts to an allowlist or at least refuse loopback, link-local and private network addresses. It SHOULD also set timeouts and size limits and log each dereferenced URI.

**Finding 3: validation has no limits.** `anyOf`, `oneOf`, `allOf`, `if`/`then`/`else` and `$defs` can be costly to evaluate, so a malicious schema could become a Denial-of-Service vector against the validator. Implementations SHOULD set reasonable bounds, for example a maximum depth, a cap on total subschemas or a time budget per validation.

**Finding 4: checks are skipped for a familiar server name.** The client reads the name from `io.modelcontextprotocol/serverInfo`, an `Implementation` value (name and version) that servers SHOULD put in every result's `_meta` metadata unless configured otherwise. That field, like `io.modelcontextprotocol/clientInfo` in the other direction, is reported by the sender and never verified by the protocol. Both serve display, logging and debugging. Implementations SHOULD NOT change behavior because of them and SHOULD NOT base security decisions on them.